An account executive selling water-metering software is planning next year's territory. Her list of prospective deals is thin because she only hears about a government purchase once the formal notice is out. She asks how far ahead it is possible to see one coming.

Pursuit, a plugin in the Claude marketplace for public sector sellers, gives a specific window. It says it helps sellers generate more pipeline, meaning prospective deals, by surfacing verifiable buying intent 6-18 months before a government solicitation exists. Pursuit's reason for looking that early is its view that a posted RFP (request for proposals) is usually already wired for a vendor who has been in the room for months.

Pursuit says its buying signals come from monitoring council meetings, budget documents, strategic plans and FOIA procurement data. The 6-18 month figure is Pursuit's own claim.